**Q: Isn't "Teach Mode" basically a macro recorder? If the app moves a button, I'd expect playback to click the old spot and break.**

Anthropic describes it differently. In the demonstration-based pattern for computer and browser use, called "Teach Mode" in Claude in Chrome, playback isn't strict replay. Claude receives the full recorded demonstration as context and follows the same sequence of steps, but it treats the recording as a guide while reasoning about the live environment. If a button has moved or a menu has been reorganized, Claude can find the equivalent element in the current UI rather than blindly clicking at recorded coordinates. Anthropic's May 13, 2026 guide, which covers Opus 4.6, Sonnet 4.6, Haiku 4.5 and Opus 4.7, calls this the key insight.